Anthropic itself switched on **Allow API keys to perform sensitive actions** in some Claude Console organizations so that their existing scripts would keep working. This setting lets API keys send sensitive Admin API requests, the ones that change access, weaken protections, or move data. An organization can therefore have it enabled without any of its admins having chosen that. The Security page at platform.claude.com/settings/security shows the current state, and the setting should be turned off when nothing depends on it.